**Is this line custom or generated? A check for the Anthropic Python SDK**

Before changing a line in anthropic-sdk-python, a contributor needs to know who owns it, because a line written by the code generator probably needs its fix in the generator. Custom code can be recognised by comparison: it shows up in the working copy but not in the generator's commit, whose SHA is recorded in the `Stainless-Generated-From` trailer. The comparison takes two steps, fetching that commit and then diffing one file against it, as in this example:

```sh
git fetch origin <sha>
git diff <sha> -- src/anthropic/resources/messages/messages.py
```